Since a request that is refused without the right beta yields nothing to redeem, the decision to opt in has to be made before the first call to Claude goes out. Adding the beta once the refusal has arrived does not produce a credit token for that refusal. The practical rule is to attach it to every request that might be refused. The value to send is `fallback-credit-2026-07-01`, which turns on fallback credit, the Claude Platform beta that lowers the cache cost of retrying on another model.